**Finding out what was removed**

Several supplier notes have vanished from what a restaurant group's purchasing agent remembers. Luca, the developer on call, needs a list of removals only, without scrolling past every new note and edit.

Managed Agents memory stores on Amazon Bedrock label each memory version, the record of one change, with an `operation` field. Its value is `created`, `modified` or `deleted`. The beta List Memory Versions endpoint has a query parameter of the same name that returns only versions recording that kind of change:

```
GET /anthropic/v1/memory_stores/{memory_store_id}/memory_versions?operation=deleted
```

On those `deleted` versions, `content`, `content_sha256` and `content_size_bytes` are `null`. Luca can still read `created_at` and `created_by` to learn when each removal happened and who made it. Passing `created` or `modified` lists additions or edits instead.